**Q: Memory import into Claude is paid-only, right? I'm on Free.**

No, the Free plan has it too. Importing memory, meaning bringing the context another AI provider has stored about you into Claude, is available on Free, Pro, Max, Ultra, Team, and Enterprise plans. The places to do it are Claude on the web and Claude Desktop, so use either of those and your Free account qualifies. Keep in mind that memory imports are experimental and still in active development, and Claude may not always successfully incorporate imported memories.